**Six linked organizations: how many secrets do I provision?**

*Setting up our secrets store for a Compliance API integration. Six organizations sit under one parent. Six keys?*

One is enough, provided that the Compliance Access Key covers the parent organization. Such a key returns data from every linked organization underneath the parent, so it reaches the entire tree.

To confirm its reach, call List organizations (`GET /v1/compliance/organizations`). The endpoint returns every organization that the key covers, sorted by `created_at` ascending, which puts the oldest organization first. The results are paginated, so when `has_more` is `true`, pass `next_page` back as the `page` query parameter before you count them. Each record's `uuid` then goes into the per-organization endpoints under that same key.